Effective Description for AI research supplies context, according to Claude Academy's AI Fluency for Small Businesses course, where Description is the skill of communicating a goal so the model can act on it. A research prompt should explain three things: what the business does, what the owner is trying to accomplish, and what the owner specifically needs to know.